**We have two codebases, one calling the Messages API directly and one built on Claude Managed Agents. Do both follow the same upgrade path to Claude Opus 5.6?**

No, they take separate routes. The Claude Opus 5.6 migration guide is written for Messages API code. It handles moves from Claude Opus 5.5, from earlier Opus models, and from Claude Sonnet 5 or later, and it gives the new model ID, the thinking block rules, the request settings that return errors, and a checklist for each starting model.

Your Claude Managed Agents project follows a different procedure: the steps for moving an agent to a new model. Plan the two upgrades as separate pieces of work.